Cash gets stuck when stock bought at the peak rate sells slowly into the off-season. An order for 60 days of busy-rate supply, placed six weeks ahead of the season's close, includes a month of goods with no matching demand, left shelved until next year at the old cost. Carrying over can still make sense for some items, like a filter that keeps well while its price only goes up. Anthropic's inventory-planner skill, in the Small Business plugin, therefore caps orders at the season's end yet lets the owner override, with both the capped and uncapped figures shown.